**Briefing: Rogo for investment and advisory teams**

*What it is.* Rogo is listed on the Claude Marketplace as a finance research platform powered by Claude. Its own positioning, in the words of the listing's tagline, is "Work with an analyst who already knows the deal," and the listing frames Rogo as a finance-specific thought partner that users reach via Claude.

*What it researches.* For teams doing investment or advisory work, Rogo studies companies and industries. Its analysis takes in markets, the competitive landscape, business models and key trends.

*How it supports decisions.* The listing says Rogo helps users get ready for critical decisions in four ways: it streamlines deal work, helps with diligence on opportunities, answers investment questions, and brings users up to speed before meetings.

*How to buy it.* Purchases go through the Claude Marketplace. An organization that already has a commitment with Anthropic can put that commitment toward Rogo. Organizations that want to find the right purchasing path are invited to contact the team through the listing.